**Q: My understanding is that `/diff` in Claude Code always queues until Claude finishes its turn. Correct?**

Not always. It depends on the layout. In Claude Code's `diff` mod, once the pane has been opened docked beside the transcript for the first time, `/diff` runs at once for the rest of the session, even while Claude is working. The transcript line that records the toggle, `Diff panel shown` or `Diff panel hidden`, follows when the turn ends.

Your description holds without the fullscreen layout, which is the layout that docks the pane: there `/diff` waits for the turn to end. When the pane is docked in a terminal, its header says `/diff to close`, provided it has room and the prompt has the keyboard.